**`Cross-Origin-Embedder-Policy: require-corp` and third-party content**

`Cross-Origin-Embedder-Policy: require-corp` is one of the headers used to enable SharedArrayBuffer for the Zoom Meeting SDK Web, and it blocks third-party resources that lack CORS headers. The Zoom plugin's SharedArrayBuffer guide offers two fixes. One is to use `credentialless` as the header's value instead of `require-corp`. The other is to add `crossorigin="anonymous"` to external resources, as in this `<img>` tag:

```html
<img src="https://example.com/image.jpg" crossorigin="anonymous">
```